**Q: Where do I go to change which websites Claude in Chrome has access to? I can't find the setting.**

Site access is managed in the Claude in Chrome extension settings. To get there:

1. Click the Claude extension icon.
2. Click the three dots in the upper right corner of the side panel.
3. Select "Extension settings."

You'll land on the Permissions page. It lists the sites that have "always allow" status under **Your approved sites**, lets you revoke permissions for specific websites, and shows your permission history. "Always allow" is the ongoing permission that lets Claude take multiple actions on a site without asking each time.